Teachers using an online course-builder see a small bar that shows how large their drafting session has grown. Ever since the developer turned on reuse of earlier turns, the bar has barely moved, even in sessions that run all afternoon.

The bar reads only `input_tokens`, and with prompt caching on the Claude API that field is just the uncached remainder. The prompt is split across three `usage` fields: tokens processed at full price, tokens written to cache on this request, and tokens served from cache. The full prompt size is their sum. In Python with the Claude SDK:

```python
total_prompt_tokens = (
    response.usage.input_tokens
    + response.usage.cache_creation_input_tokens
    + response.usage.cache_read_input_tokens
)
```

Feeding `total_prompt_tokens` to the bar makes it track the real size of the session, however the tokens were billed.